**Q: Where in `sessions.create()` do the worker agent IDs go? I assumed a Claude Managed Agents team session takes a list of agents.**

Nowhere. The roster, meaning the list of agents that a coordinator can delegate to, lives in the coordinator's own `multiagent` config, and Claude Managed Agents (beta) resolves it from there when the session starts. You pass the coordinator's ID as `agent`, exactly as you would for a solo agent:

```python
session = client.beta.sessions.create(
    agent=orchestrator.id, environment_id=env.id, async_tools={"type": "enabled"},
    budget={"type": "limit", "max_list_cost": {"amount": "2500", "currency": "USD"}},
)
```

Nothing in that Python call names a worker. The `budget` (in cents, so $25 here) is present because a coordinator with dynamic workflows on should have one. Your client still creates one session and reads one stream.